After Anthropic enables the **Continue with Claude** dialog box (beta) for a connector listing, there is no way to show it to testers alone, so problems are best caught earlier. A developer can see the dialog box repeatedly before launch, without triggering Anthropic's review, by opening the connector's test page on claude.ai. There, both **Connect** and **Test again** bring it up on every click.